The Synapse.org connector lets Claude search for reusable scientific data across the entire Synapse.org platform. A researcher states the request in plain language, for example:

- "Find RNA-seq datasets related to Alzheimer's disease in Synapse"
- "Search Synapse for single-cell transcriptomics datasets"
- "Find genomic sequencing data for plexiform neurofibromas in the NF Data Portal"

Access to the data remains subject to each project's access controls.